Effective AI agent workflows are the stated aim behind the compact, structured results that Claude gets back when it queries Starburst catalogs with the Starburst plugin. This description comes from the plugin's listing in the Claude marketplace on claude.com, which presents the plugin as a way to retrieve data securely from federated data sources. The listing attributes those results to the Starburst MCP server, the server that supplies Claude with a secure, read-only SQL tool.